# Design note: a test-and-deploy agent with Claude API async tools

The agent has three custom tools: one runs a test suite, one cancels a job, and one deploys. It runs on a model that supports async tools, a Claude API feature in which a slow call is first answered with a running result (`"status": "running"`) and its output follows in late results.

**Choosing when tests go async.** A tool's definition carries no async marker, so the tool loop decides for each call. We considered always sending a running result for the test tool, and adding our own input such as `run_in_background` so that Claude chooses. We picked a third option: the loop sends a running result only if the tests haven't finished after a few seconds. Calls that finish sooner get an ordinary result.

**Job IDs.** Each running result states that the work is still in progress and names the job:

```json
{
  "type": "tool_result",
  "tool_use_id": "toolu_01",
  "content": "Started job 12. The tests are still running.",
  "status": "running"
}
```

The cancel tool accepts a job ID, so Claude needs that ID to use it. Since several suites can run at once, every late result repeats its job ID, which can help Claude match output to the right call.

**Gating the deploy.** While a call is running, Claude can call a risky tool, such as a deploy or a payment, before an approval or a check has passed. For this agent, a deploy call could arrive while job 12 is unfinished. The deploy handler therefore enforces the check in our own code: it looks up whether the tests passed and refuses to deploy if they haven't.